**Latency matters most for my app. Should I skip Claude Sonnet 5.6, since it can't stop thinking?**

Try two things before falling back. On the Messages API, first set `output_config={"effort": "low"}`; at that level Claude Sonnet 5.6 thinks less and can skip thinking on simpler requests. If responses remain too slow, prompt the model to think less, accepting that quality can drop, particularly on tasks that need reasoning. Only when both fall short should you use Claude Sonnet 5.5, or stay on it if you're already there. That model turns thinking off with `"between_tools"` rather than `"disabled"`, as in this Python call:

```python
client = anthropic.Anthropic()

client.messages.create(
    model="claude-sonnet-5-5",
    max_tokens=4096,
    thinking={"type": "between_tools"},
    messages=[{"role": "user", "content": "..."}],
)
```